To put text in a slide's title with python-pptx, code can look for the placeholder whose type is 1, which marks a TITLE. The loop below visits every shape, skips any without a `placeholder_format` attribute, and writes to `shape.text` when the type matches:

```python
for shape in slide.shapes:
    if hasattr(shape, 'placeholder_format'):
        if shape.placeholder_format.type == 1:  # TITLE
            shape.text = "Slide Title"
```

This title-filling pattern comes from the SKILL.md template of ppt-template-creator, the skill in the financial-analysis plugin of Anthropic's anthropics/financial-services repository that turns a PowerPoint template into a reusable skill.